`This organization doesn't allow signing in without an API key` is an error that an `ant` CLI sign-in using `--admin` can return for a Claude Console organization. The fix is to rerun the sign-in commands with `--scope "org:admin"` in place of `--admin`:

```bash
unset ANTHROPIC_API_KEY
ant auth login --profile admin --scope "org:admin"
export ANTHROPIC_AUTH_TOKEN=$(ant auth print-credentials \
  --profile admin --access-token)
```

A token obtained this way can manage the organization but can't call Claude.